**The ELA exit ticket in the k12-lesson-plan-creation skill**

Anthropic's `k12-lesson-plan-creation` skill, published in the GitHub repository anthropics/k12-teacher-skills, builds standards-aligned lesson plans. When the subject is English language arts, it loads a reference file, `references/ela.md`, that spells out how a lesson should end. The closing check is called the exit ticket. It is the final phase of the Lesson Sequence, and the plan pulls it in with `from_shared:exit_ticket` beneath that phase's header. The ticket holds a single item, aimed at the hardest inference or application that the standard asks of students.

What the item looks like depends on the grade band. A K-2 phonics lesson pairs word-reading with word-spelling. A K-2 comprehension lesson uses an oral check or a simple written one. From grade 3 through grade 12, students answer a text-dependent question that requires evidence. Grades 6-12 have one alternative: a self-assessment in which students return to the quick-write they did during the Launch, the lesson's opening phase.

Student responses are sorted into three buckets named Got it, Almost there and Needs re-teaching.

In `lesson.json`, the file where the skill records lesson content, the ticket is registered once under `shared` in this shape:

```
shared.exit_ticket: {student: <prompt>, teacher?: <collection note>}
```

The `student` field carries the prompt, and the optional `teacher` field carries a note on collecting responses. The criteria for sorting are written separately, as a `cards` block that goes into the lesson plan after the exit ticket has been pulled in. The file `example_lesson.json` shows this arrangement.